Two files downloading at once raise a matching problem: when one finishes several calls later, which one was it? The Claude API's browser use tool (`browser_toolset_20260801`) solves this with an identifier that the application picks, such as `"dl-1"`, and sends along with `url` on every event for that file. Since downloads are asynchronous, those events can land on separate tool results, each inside the `state_changes` array of a `browser_state` block. The identifier field is `download_id`. The events it links are `download_started` at the beginning, then `download_completed` on success or `download_failed` on a failure or cancellation.